For a maintenance runbook at a hotel group, a developer must describe what the on-duty Owner will see right after submitting the company's AWS KMS key in claude.ai, including how long to wait and when to escalate.

On Claude Enterprise, clicking **Add** for a customer-managed encryption key (CMEK) starts a check that can take up to 30 seconds. The runbook needs two branches:

- **Encryption key configured.** The key was added. Click **Done**. It protects data written from then on, and users should be told which features changed.
- **The encryption key couldn't be added.** Find the cause and retry. The fixes for AWS KMS cover a failed **Add**.

A warning belongs above both branches: a successful add can't be undone, the key can't be removed or replaced, and Anthropic can't recover the protected data if the key is deleted.